# Questions and Answers on the Productised Plugin

**Where is Productised found, and how is it described?**
It appears among the plugins in the Claude marketplace on claude.com, under the line "AI-Powered Inbound for Claude".

**What is it for?**
Its listing says that it lets people create, edit and manage AI-powered lead magnets and outcomes without leaving Claude. A lead magnet is an offer used in marketing to attract prospective customers.

**Does a plugin with an inbound tagline have any outbound tools?**
Yes. Three Productised tools carry "outbound" in their names: `enable_outbound_personalisation`, `generate_outbound_url` and `generate_outbound_urls_from_csv`. The first uses the British spelling "personalisation", with an s, in the same manner as the plugin's own name.

**How do the two URL tools differ in name?**
`generate_outbound_url` is singular. `generate_outbound_urls_from_csv` is plural and names CSV, the comma-separated values file format, as what the URLs are generated from.

**Which tools refer to a "brain"?**
There are four. Two begin with add, namely `add_brain_memory` and `add_brain_source`. The third is `brain_ask`, and the fourth, `delete_brain_item`, is the one with a delete verb.

**Is there a tool whose name refers to a connection?**
Productised lists `add_mcp_connection`. It begins with the same verb as the two brain tools for memories and sources, but its name does not include "brain".